# Questions and Answers on the Zoom GraphQL API (Beta)

**Where in Anthropic's repositories is this API described?**
The knowledge-work-plugins GitHub repository contains a partner-built Zoom plugin, and that plugin's rest-api skill includes a reference for the Zoom GraphQL API (Beta).

**What is the API for?**
The reference offers it as an alternative to REST. One endpoint serves for querying Zoom data and for mutating (changing) it, and the caller requests precisely the data it needs instead of accepting the output of a fixed endpoint.

**What is that endpoint?**
It is `https://api.zoom.us/graphql`. Requests to it are HTTP POSTs with a JSON body that contains `query` and `variables`.

**Is there a playground?**
Yes. The reference lists it at https://nws.zoom.us/graphql/playground, a different host from the API endpoint.

**Does GraphQL need a schema?**
It does. The reference calls the GraphQL schema mandatory and strongly typed, whereas the Zoom REST API's schema, in OpenAPI form, is optional.

**Which of the two is easier to learn?**
REST, by the reference's account. It marks the learning curve as lower for the REST API and higher for the GraphQL API.

**How do the sample helpers treat failures?**
Both the JavaScript version, built on `fetch`, and the Python version, built on `requests.post`, parse the JSON response and look for `errors`. If it is present they raise an error with `errors[0].message`, and if not they return `data`.